# Design note: why order matters in a Claude Enterprise role-based permissions rollout

Role-based permissions on Claude Enterprise are set up in a fixed sequence: build roles and groups, migrate members, then enable features for the organization. Two different failures explain the order.

**The switch that activates custom roles.** A custom role does nothing for a member until that member's role is set to "Custom." Members who remain User, Admin, or Owner get permissions directly from those roles. Migration is the act of setting "Custom," and it changes where a member's permissions come from.

**Failure one: migrating too early.** A member moved to "Custom" before setup is complete loses their previous role and all governed features at once. Migration therefore waits until the custom roles exist, admin and connector permissions are configured (if the organization uses them), groups are created, and every member has been verified as assigned to a group.

**Failure two: enabling a feature too early.** Organization-level features should be enabled only after roles, groups, and member migration are all complete. Custom role capabilities are then already in force, and there is no window in which unauthorized members could reach the feature. The toggle is on the feature's own settings page, for example Organization settings > Cowork, and enabling it requires the Owner role.

**What the toggle means at the end.** By the time the feature is enabled, custom role permissions already control who can use it. Turning it on is best read as "available for role-based assignment" and not as "on for everyone." For settings managed this way, both the organization setting and the role setting must be on for a member to get access.